**When to check the proxy's logs for a failed artifact read**

A proxy sometimes fails to open a tunnel for its own reasons, for example because it can't reach the host that serves artifact content. Claude Code passes along the status that the proxy returned, and the proxy's logs are the place to look that status up. This is the right step whenever the "proxy refused the connection" message for an artifact carries something other than 407 or 403, with `HTTP 502` as one example.